To give Claude Desktop access to Claude Code's tools, have the app connect to Claude Code as a stdio MCP (Model Context Protocol) server. Under `mcpServers`, add an entry whose `command` is `claude`, whose `args` are `mcp` and `serve`, and whose `env` is empty. Confirming each tool call remains the responsibility of the MCP client. This configuration goes in `claude_desktop_config.json`:

```json
{"mcpServers": {"claude-code": {"type": "stdio", "command": "claude", "args": ["mcp", "serve"], "env": {}}}}
```